Plain objects are enough to describe a subagent in a TypeScript program built on the Claude Agent SDK, and `query` from `@anthropic-ai/claude-agent-sdk` is the only import the definition needs. Each object sits under a key that names the subagent, the separate agent instance Claude can delegate to. The whole map belongs inside `options` in the argument to `query()`, under the `agents` property.

```typescript
import { query } from "@anthropic-ai/claude-agent-sdk";

const prompt = "Review the authentication module for security issues";

for await (const message of query({
  prompt,
  options: {
    agents: {
      "code-reviewer": {
        description: "Use for quality, security, and maintainability reviews.",
        prompt: "Identify security vulnerabilities and suggest specific improvements.",
        tools: ["Read", "Grep", "Glob"],
        model: "sonnet"
      }
    }
  }
})) {
  if ("result" in message) console.log(message.result);
}
```